**`user.define_outcome` or `user.message`: one kickoff per session**

`user.define_outcome` and `user.message` are the two kickoff events in Claude Managed Agents, where a kickoff is what sets a session (a single agent run) to work. A session is given one of them and never both. `user.define_outcome` goes with a rubric and is the default for a job that yields one deliverable. `user.message` covers the other kinds of jobs: conversational sessions, streams of questions or requests, and runs that change records in outside systems.